A handler for a short streamed text reply from the Claude Messages API sees a simple sequence: the message opens, a content block opens, content arrives in pieces, the block closes, message-level details are updated, and the message closes. Each of those six stages has its own event type. In the same order, they are `message_start`, `content_block_start`, `content_block_delta`, `content_block_stop`, `message_delta` and `message_stop`.